**Q: The Seats & credits step of the Claude for Government setup wizard has nothing to fill in. How am I supposed to add seats or credits there?**

You don't add them there. In the Claude for Government organization setup wizard, **Seats & credits** is a status display rather than a form. Two things explain this: seats are allocated outside the wizard, and Anthropic adds credits to the billing account that your organization draws from. Each line in the step is a check from the Readiness page, and each names who it is waiting on. Read the lines to find out who has to act before an item is complete.